The rigor-matched solo control in the Claude Cookbook orchestrator-pattern notebook is a single frontier Managed Agents agent held to the same verification standard as the orchestrator-and-workers team. On the authors' runs, made before the notebook moved to the `multiagent_20261001` type, it did nearly the same amount of reading as the team. Two things differed: the billing rate and the shape of the work. The solo agent worked through twenty lookups serially in one frontier-priced context, and the team ran them as parallel worker threads at the cheap rate.